The engineer on call this week dreads two messages: that an overnight data job failed, and that a headline metric jumped for no obvious reason. Both usually mean starting an investigation from nothing.

Anthropic's data team uses Claude Tag, its data agent in Slack, to begin that work. Its observability loops monitor pipelines and dashboards; a loop is a task Claude handles on schedule or in response to unusual changes. The team's August 13, 2026 article describes two responses.

When a pipeline fails, Claude starts investigating, drafts a fix, and pings the person on call. When a KPI moves unexpectedly, Claude provides likely explanations, such as a holiday effect or an upstream data change, and checks them before anyone opens a dashboard. A team wanting something similar can ask Claude to create the loop, and Claude can help design it.